# Questions from a team building a chat app on the Python Agent SDK

**We are writing a chat interface on top of Claude Code. Which entry point fits?**
Use the `ClaudeSDKClient` class. It is the choice for interactive applications, chat interfaces among them, and for programs whose next action depends on Claude's response. The other entry point is the `query()` function.

**Our design includes interrupting Claude. Could `query()` do that?**
No. Interrupts are supported by `ClaudeSDKClient` alone.

**Does choosing the client cost us custom tools or hooks?**
It does not. Custom tools, hooks, and streaming input are available with `ClaudeSDKClient` and with `query()`.

**How is a custom tool defined?**
Put the `tool()` decorator on an async function. It defines an MCP tool with type safety and yields an `SdkMcpTool`. Supply a unique `name`, a human-readable `description`, and an `input_schema`, the type or dict that defines the tool's input parameters. A fourth argument, `annotations`, is optional and takes `ToolAnnotations`, which are behavioral hints for clients.

**One input must never be negative. How do we state that?**
Pass a JSON Schema dict as `input_schema`, the form intended for complex validation. Here `count` is an integer with a minimum of 0, and only `text` appears in `required`:

```python
from typing import Any
from claude_agent_sdk import tool

schema = {
    "type": "object",
    "properties": {
        "text": {"type": "string"},
        "count": {"type": "integer", "minimum": 0},
    },
    "required": ["text"],
}


@tool("repeat_text", "Repeat a piece of text", schema)
async def repeat_text(args: dict[str, Any]) -> dict[str, Any]:
    return {"content": [{"type": "text", "text": args["text"] * args.get("count", 1)}]}
```